**Q: Which setting lets Claude reply with charts and images in Claude Desktop on 3P? I figure it also switches connector widgets on and off.**

The key is `mcpAppWidgetsEnabled`, a boolean labeled "Interactive content" and available since version 4.4212.0. It lets Claude answer with images, or with a chart, quiz, itinerary or other card. Claude finds images where web search uses Brave.

Your assumption about widgets is mistaken: on the computer, connectors' widgets (MCP Apps) show whether this key is on or off. Also note one gap in logging. If you record Claude's responses with OpenTelemetry, the cards are missing from the recorded responses.